**Quick one: which platforms support permission policies for Claude Managed Agents?**

Four of them, each in beta and each for all models:

- Claude API
- Claude Platform on AWS
- Claude Models on Google Cloud (Anthropic managed)
- Amazon Bedrock

Permission policies decide whether a tool call runs unchecked (`always_allow`), waits for your approval (`always_ask`), or is judged by the server (`auto`). Amazon Bedrock is the one to watch, because its defaults differ: an agent toolset or MCP toolset that a request sends with no policy gets `auto`, or `always_ask` where `auto` isn't available. Note that Claude Platform on AWS and Amazon Bedrock are separate entries, and that default is specific to Amazon Bedrock.